Diego has just joined a fintech team whose LLM gateway exposes Amazon Bedrock's own API format. He has the gateway's address and wants Claude Code on his laptop to send requests shaped the way Bedrock expects.

He connects in the Amazon Bedrock format by setting two variables together, with the base URL pointing at the gateway:

```bash
export CLAUDE_CODE_USE_BEDROCK=1
export ANTHROPIC_BEDROCK_BASE_URL=https://gateway.example.com
```

A colleague whose gateway exposes the format of Google Cloud's Agent Platform, formerly Vertex AI, uses the other pair, which keeps the `VERTEX` spelling:

```bash
export CLAUDE_CODE_USE_VERTEX=1
export ANTHROPIC_VERTEX_BASE_URL=https://gateway.example.com
```

With either pair set, Claude Code uses that provider's model IDs, request fields, and defaults. On Diego's machine, a request names its model in Bedrock's form, such as `us.anthropic.claude-opus-4-8`.